**Q: We've run multi-stage LLM pipelines for a while. My understanding is that Kepler recommends splitting stages between Opus and Sonnet instead of standardizing on one model. Accurate?**

Yes. The Kepler team calls this best practice "Match models to stages": use Claude Opus for complex reasoning and Claude Sonnet for constrained, high-throughput tasks. In the team's view, running everything on one model leaves either quality or cost on the table. Anthropic's April 30, 2026 article on Kepler, the maker of the Kepler Finance research platform, shows how the company applied the advice. Kepler used Opus 4.7 for decomposing intent, resolving ambiguity and producing structured execution plans, and Sonnet 4.6 for higher-throughput stages where tasks are more constrained.